**The `q` parameter of `files.list` in Google Drive API v3**

`q` holds the search query language of `files.list`. Terms are combined with `and` or `or`, negated with `not` and grouped with parentheses. String literals go in single quotes, and the characters `'` and `\` are escaped with `\`. The google-drive-api skill's reference in anthropics/claude-tag-plugins describes these rules. Two terms joined by `and` read like this:

```
name contains 'report' and trashed = false
```